# Troubleshooting: a Claude Code session uses more tokens than expected

**Symptom.** Token usage in Claude Code climbs quickly even though prompt caching and auto-compaction are already at work. Prompt caching lowers the cost of repeated content like system prompts, and auto-compaction summarizes conversation history as it nears the auto-compact window. Token costs still follow context size, so a large context remains expensive.

**Diagnose.** Check current token usage with `/usage`, or configure the status line to show it all the time. Then run `/context` to find out what is consuming space.

**Possible cause: MCP servers.** An MCP server adds tools that Claude can call. Claude Code defers MCP tool definitions by default, which means only tool names and server instructions enter context until Claude uses a specific tool. That overhead can be cut further:

- Run `/mcp` to list the configured servers, and disable the ones you are not actively using.
- Prefer a CLI tool where one is available. Claude can run `gh`, `aws`, `gcloud`, and `sentry-cli` directly, and these tools remain more context-efficient than MCP servers because they add no per-tool listing.

**Possible cause: many file reads in unfamiliar code.** With text-based search, finding a symbol can take a grep followed by reading multiple candidate files. For typed languages, install a code intelligence plugin, which gives Claude precise symbol navigation so that one "go to definition" call does that job. The installed language servers also report type errors automatically after edits, which lets Claude catch mistakes without running a compiler.